Catching a mistyped rate before it is saved is why the Claude for Manufacturing plugin displays a plant's rate values exactly once, in a separate part of an approval draft. Nothing is written until the plant explicitly says yes, and the saved entry is marked confirmed and carries the giver's name and the date. Margin is collected as a default figure along with exceptions for particular customers or job types, held in this JSON shape:

```
{"default":0.32,"by_customer":{"EXAMPLE-AEROSPACE":0.28},"by_job_type":{"prototype":0.45}}
```

The step that does all this is step 10 of the `onboarding` skill.